Mei maintains a virtual classroom app. Her recording panel needs to update itself whenever recording starts or pauses, and to stop listening once a student leaves the screen.

The Zoom plugin's example `RecordingControls` React component for the Zoom Video SDK for Web, found in anthropics/knowledge-work-plugins, does both inside one `useEffect`. It subscribes to `recording-change` and copies `payload.state` into the status. It subscribes to `individual-recording-change` and shows the consent dialog when `payload.state === 'Ask'`. The cleanup function removes both handlers with `client.off(...)`, and the dependency array is `[client, recordingClient]`, where `recordingClient` comes from `client.getRecordingClient()`.

```typescript
useEffect(() => {
  const handleRecordingChange = (payload: { state: RecordingStatus }) => {
    setStatus(payload.state);
  };
  const handleIndividualRecording = (payload: { state: string }) => {
    if (payload.state === 'Ask') {
      setShowConsent(true);
    }
  };

  client.on('recording-change', handleRecordingChange);
  client.on('individual-recording-change', handleIndividualRecording);

  return () => {
    client.off('recording-change', handleRecordingChange);
    client.off('individual-recording-change', handleIndividualRecording);
  };
}, [client, recordingClient]);
```